**Why does the Claude vision sample call the API twice for one picture?**

*I copied Anthropic's Python sample, which sends an image as base64 and then sends it again as a URL. I kept both calls because I figured the first uploads it and the second uses it.*

The two calls are independent, and you should keep just one. In the Messages API, `base64` and `url` are source types for an image block, meaning two different ways to hand Claude the same picture. The sample makes a separate request with each so that you can see both shapes, and each request carries its own image and question.

Keep the `base64` request if your code encodes the image and sends its data. Keep the `url` request if you'd rather pass the image's address. Delete the other one.